**Worked example: a fold that lowered latency and broke a task**

Anthropic reported a test on a sample support agent in its October 22, 2026 article "Building agents: When to fold subagents into your main agent loop". The test shows why the article tells teams to read more than the final eval score when they remove a subagent, an agent with its own context window, tools and instructions.

*The general method.* Anthropic recommends folding subagents into the main agent one at a time, turning each one's prompts into skills and its API calls into MCP tools. The team then compares eval results with and without the subagent and decides which version to keep, examining which individual tasks flipped.

*The result.* Folding one subagent into another lowered latency. It also broke a process that had been passing. The main agent was holding the order lookup tool and answered on its own, without asking the shipping specialist for the delivery date. The break appeared in only one run out of two.

*The precautions Anthropic draws from it.* Each eval task should be run more than once. Before each change, the eval should contain a task for every chain of agents that runs together in production and a task for every rule the agent must not break.

*Where such chains matter again.* Chains of agents also identify merge candidates. Anthropic advises merging specialists that chain on each other's output, touch the same data, or are often called together. If a significant share of production traffic is one specialist followed by a second, the two form a tightly coupled pair and are a candidate for a single domain agent. A small end-to-end eval should exist before the first merge, and the most-used subagents come first.